Half of the Claude traffic at an auto-parts marketplace is absent from its traces. The listing writer, built on the Anthropic SDK with a tracer provider registered, appears as expected. The fitment checker uses the OpenAI SDK and the price-alert job makes hand-written HTTP calls, and neither appears at all.

This follows from how OpenTelemetry tracing on Claude Platform is scoped. SDK tracing covers only clients that use the Anthropic SDK. API tracing, produced by the Claude API, covers any client, the OpenAI SDK included, whether it runs alone or together with SDK tracing. Adding a destination in the Claude Console or with the Admin API brings in the two missing services. That step requires the Admin permission and one of these platforms: the Claude API, Claude Platform on AWS, or Claude Models on Google Cloud (Anthropic managed).